On third-party (3P) deployments of Claude Desktop, a Model Context Protocol (MCP) tool call was given 180 seconds by default before timing out. An organization whose tools need a different limit changes that duration with a dedicated setting, introduced on 2026-08-25 in Claude Desktop v1.37937.0. The name of the setting is `mcpToolTimeoutSec`.